**What the timing probe is for**

A timing probe times one request shape against the Claude API. It suits three kinds of latency change: prompt caching, a shorter prompt, and a per-call setting. Its result is a timing only and carries no information about answer quality. A change that looks faster under the probe therefore still has to pass the project's eval, its own quality test, before anyone calls it a win; until then the timing is labeled "quality not checked".